When a landscaping job closes, the company's developer removes the matching agent run and assumes everything tied to it shares one lifetime. Later she finds the site photos she uploaded still present and the planting plan the agent wrote gone.

Retention in Claude Managed Agents (beta) is set resource by resource:

| Resource | How long it is kept |
| --- | --- |
| Session history | Until you delete the session; archiving keeps it |
| Sandbox state | 30 days after the sandbox is created |
| Files the session produced | Deleted with the session |
| Uploaded files, memory stores, vaults | Not deleted with the session |

That explains both surprises. The planting plan was a file the session produced, so it had to be downloaded before deletion. The photos were uploads, which need a separate delete, as do memory stores and vaults.